The "Features of Claude" module in the Claude Academy course "Claude with Google Cloud's Vertex AI" covers four features: extended thinking, image support, citations and prompt caching. The first three have one lesson each. Prompt caching has three lessons, titled Prompt caching, Rules of prompt caching and Prompt caching in action. A quiz on features of Claude finishes this sixth module.